**Q: I'm brand new to Claude Cowork and honestly a bit lost. Is there some kind of walkthrough that gets my work tools hooked up?**

Yes. Open a new conversation, type this, and press enter:

```
/setup-claude
```

Claude then guides you through setup inside the conversation. You pick your role, install a plugin matched to that role, and connect the tools that the plugin uses. A plugin is a package of skills, connectors, and slash commands for a role. The tools you connect can include Slack, Google Workspace or Microsoft 365, and whichever other systems your role relies on day to day.